The team behind a mobile banking app has its own test runner and wants its Claude agent to request a run of one particular test file. In Claude Managed Agents this is a custom tool, meaning a tool the developer defines, declared in the `tools` list of `client.beta.agents.create` in the Python SDK. The entry has `"type": "custom"`, a `name`, a `description` and an `input_schema` that describes the arguments. Here the schema requires a `test_path` string. A custom tool carries its own `permission_policy` directly on the tool entry, with no `default_config` wrapper around it. Under the `auto` policy, a call can pause for approval.

```python
agent = client.beta.agents.create(
    name="Code Reviewer",
    model="claude-opus-5-6",
    tools=[{
        "type": "custom",
        "name": "run_tests",
        "description": "Run the test suite",
        "input_schema": {
            "type": "object",
            "properties": {
                "test_path": {"type": "string", "description": "Path to test file"}
            },
            "required": ["test_path"],
        },
        "permission_policy": {"type": "auto"},
    }],
)
```